The Accounting Email Listener is a Python script, `accounting_email_listener.py`, in the email-agent demo of the anthropics/claude-agent-sdk-demos repository. It watches a Gmail account automatically, picks out messages that relate to accounting, and tags them with a label named 'finance'. The script creates that label itself, colors it green, and applies it to each matching email so that financial mail is easy to organize.